**Ending the spending without losing the findings**

Someone who wants an eval-based speed test of a Claude API workload to end can say stop: billing ceases and the findings so far are reported. That report, like the report after any other ending, names each untried lever, unrun configuration and uncrossed combination, with an expected size and a price to test. Where the current setup is the fastest eligible choice both at today's cost and within the cost limit, it concludes "no changes recommended". These are the reporting rules for ending a measured latency search.